Nothing reveals automated outreach more plainly than a scheduled follow-up reaching someone who has already written back. For that reason, any answer halts the remaining messages, and even an out-of-office notice counts until it expires. Timing has a hard limit too, since a single 48-hour span may never contain two messages. The channel follows the prospect: someone who answered by text message is followed up by text. These three requirements apply across all scenarios handled by outreach-composer, the skill for outreach sequences in Anthropic's Small Business plugin.